`scheduled_task_id` is a string-or-null field on the remote sessions that the Compliance API returns from `GET /v1/compliance/apps/sessions/remote`. It holds the ID of the scheduled task whose run started the session, and that ID is prefixed `trig_`. The task it points to may no longer exist. The field is null when no task is recorded, even if a task did start the session or ran in it.